Hana has three values in her terminal: a key issued by the Console, the id of her self-hosted environment, and the address of the API. She is unsure whether they belong in the Helm settings file or should be handed to each pod that runs a Claude agent session.

The Kubernetes recipe for Claude Managed Agents self-hosted sandboxes, installed with the `cma-sandboxes` chart, puts all three into one Secret in the sandbox namespace:

```sh
kubectl -n cma create secret generic cma-environment \
  --from-literal=ANTHROPIC_ENVIRONMENT_KEY="$KEY" \
  --from-literal=ANTHROPIC_ENVIRONMENT_ID="$ENV_ID" \
  --from-literal=ANTHROPIC_BASE_URL="https://api.anthropic.com"
```

If Hana uses a custom base URL, it replaces `https://api.anthropic.com` in the last line. The chart runs a dispatcher pod beside the per-session sandbox pods, and the dispatcher is the only pod that mounts this Secret. She should limit who can read it, because whoever holds the key can read every session in the environment and post tool results to it.